**Which namespaces do the C# tool runner types come from?**

*I'm setting up the `using` block for the tool runner in the Claude C# SDK. Since it's a beta feature, should I point every type at the beta namespace?*

Not every one. Anthropic's C# example for the tool runner, the beta helper that handles the agentic loop of tool calls and results, declares three aliases. `MessageCreateParams` and `InputSchema` both point to their versions in `Anthropic.Models.Beta.Messages`. `Model` is the exception: its alias targets `Anthropic.Models.Messages.Model`, with no `Beta` in the path. With those in place, the code can write `new MessageCreateParams`, `new InputSchema` and `Model.ClaudeOpus5_6` in short form.

```csharp
using System.Text.Json;
using Anthropic;
using Anthropic.Helpers.Beta;
using Anthropic.Models.Beta.Messages;
using MessageCreateParams = Anthropic.Models.Beta.Messages.MessageCreateParams;
using InputSchema = Anthropic.Models.Beta.Messages.InputSchema;
using Model = Anthropic.Models.Messages.Model;
```